A build engineer at an animation studio wants the render-farm scripts that call Claude to run under a machine identity instead of his own account, and he intends to set that identity up from code. His role in the studio's Claude Console organization is `developer`.

The machine identity he describes is a service account (`svac_...`). The Admin API's service-account endpoints accept only an access token with the `org:admin` scope, sent in the `authorization: Bearer` header. In a Claude Console organization, signing in with the `org:admin` scope requires the admin organization role. The `developer` role can use the playground and manage API keys, which isn't enough to obtain that token.

He has two routes: ask a colleague who holds the `admin` role to sign in and run the setup, or have an admin change his role to `admin`.